**Our team uses Claude Platform on AWS and plans to run Managed Agents in self-hosted environments. I heard self-hosted supports persistent memory, so we can rely on memory stores there, correct?**

Not in that combination. Managed Agents memory stores, the public beta collections of text documents that persist across sessions, are not available on self-hosted environments on Claude Platform on AWS. The same restriction applies to self-hosted environments on Claude Models on Google Cloud (Anthropic managed). What you heard is true of self-hosted environments outside those two platforms: sessions attach a store through `resources[]`, and the SDK worker `EnvironmentWorker` keeps a synced local copy at `/mnt/memory/<store-name>/`. For a self-hosted deployment on either named platform, design the agent without depending on memory stores.